`MessageCreateParams` describes the request that has `claude-opus-5-6` summarize a PDF uploaded through the Claude Files API. In the Anthropic C# SDK (12.41.0 or later, no beta header), it holds one `UserMessageParam` whose content is a document block followed by a text block. Here `meta` is the `FileMetadata` returned by `client.Files.Upload`; if that file has expired, the call fails.

```csharp
var message = await client.Messages.Create(new MessageCreateParams
{
    Model = "claude-opus-5-6",
    MaxTokens = 1024,
    Messages =
    [
        new UserMessageParam
        {
            Content = new List<ContentBlockParam>
            {
                new DocumentBlockParam { Source = new FileDocumentSource { FileID = meta.ID } },
                new TextBlockParam { Text = "Summarize this document." },
            },
        },
    ],
});
```